**Why a store's `description` is written for the agent**

The words entered as a memory store's `description`, and any `instructions` supplied when attaching it, are read by the agent itself. Claude Managed Agents combines them with the display name, the access mode, and the sandbox path where the store is mounted, which tells the agent where to look. This happens for each store that the beta feature mounts in a session's sandbox. The result is a brief mount description inserted automatically into the system prompt.